With an hour before a call, a privacy attorney has thirty citations to check in a draft memo and wants to know which to check first.

The dpa-review skill in the privacy-legal plugin of Anthropic's claude-for-legal repository sorts citations drawn from model knowledge into three tiers:

- `[settled]` marks stable, well-known references such as GDPR Art. 28, Art. 33's 72-hour breach notice and SCC Decision 2021/914. They are still verified before filing, at lower priority.
- `[verify]` marks implementing regulations, regulator guidance, case holdings, adequacy decisions, SCC modules and versions, UK Addendum / IDTA status, thresholds and effective dates.
- `[verify-pinpoint]` marks subsection letters, clause numbers within SCCs, paragraph numbers and volume/page references. These carry the highest fabrication risk and should always be verified against a primary source.

The pinpoint tags show her where the risk is greatest.